A recruiter keeps a text file of directions for writing candidate summaries: strengths first, then gaps, then interview questions. She pastes it into Claude each time and occasionally forgets.

A skill in Claude fits this need. Skills teach Claude how a person likes a task done, and Claude follows those steps whenever that task comes up. Once the recruiter's summary method is a skill, she no longer has to supply it by hand.

Plugins are the broader option. A plugin bundles skills and connectors for a role, where connectors are the links between Claude and apps such as Gmail, Google Drive, or Slack. For one repeated task done her own way, a skill is the match. To add a set of skills and app connections suited to her job together, she would add a plugin.